A developer at a renewable-energy company is scoping an internal search tool. He has seen administrative events from all over the organization arrive in his test pull, so he assumes that conversation text and uploads from every Claude product will be reachable too.

The Compliance API has two parts with different reach. Its Activity Feed, at `/v1/compliance/activities`, surfaces administrative and resource events across the whole organization. Its content endpoints are narrower and serve only Claude Enterprise data. Those endpoints cover chats, files, projects, project attachments, and transcripts of both local sessions (on users' machines) and remote sessions (in the cloud).

The search tool can therefore index organization-wide events from the feed, but its full-text side is bounded by what lives in Claude Enterprise. He should size the design around that boundary and not infer from an event's presence in the feed that matching content can be fetched.